Sharing approaches and best practices for developing safe, trustworthy AI in line with the G7 AI Code of Conduct was the aim of submissions made by Anthropic and by its Canadian customer TELUS. Anthropic's customer story about TELUS says each company was among the first worldwide to submit. The framework they reported to is the Hiroshima AI Process Reporting Framework, abbreviated HAIP.